**Keeping raw web pages away from the expensive model**

Verifying many facts means pulling hundreds of thousands of tokens of web pages through a model, and at frontier rates that reading dominates the bill. A Claude Managed Agents (beta) team lowers the rate by letting only low-cost workers see search results and fetched pages. What travels down from the frontier orchestrator is a short brief, and what travels back up is a condensed summary of findings. This context separation between planner and readers is the entire cost advantage of the orchestrator pattern.